# Design note: consistent synthesis across a research team in Claude Cowork

**Goal.** Several researchers run studies, and product managers (PMs) should receive findings docs that look the same whoever did the interviews.

**Starting point.** The Design plugin for Claude Cowork ships with `/research-synthesis`, which clusters interview transcripts into themed findings with supporting quotes. The same plugin includes `/design-handoff`, which turns a design into a developer handoff spec and so addresses a different job. The plugin's skills are a starting point, while this team also has its own taxonomy and quote format to apply.

**Decision 1: build a team skill from a finished task.** One researcher completes a synthesis in Claude Cowork and tells Claude the team's rules, including the taxonomy and quote format. The researcher then sends:

```
Make what we've done in this task so far into a skill called /interview-findings.
```

The skill must be reviewed, and saved if Claude hasn't already saved it. After that it runs with the team's standards.

**Decision 2: share the skill.** `/interview-findings` carries the taxonomy and the quote format with it. Once it is shared with teammates, every researcher clusters observations the same way, and PMs see a consistent findings doc no matter who ran the study.

**Decision 3: use projects for recurring work.** Researchers who run studies regularly create a project from their study folder. The discussion guide, taxonomy and memory stay attached to that project.

**Division of labor.** The shared skill spreads one method across teammates, and the project keeps a researcher's study context attached to the folder.